**Q: I run a small plumbing company and have no design at all. Can the WeInc connector for Claude build a site if I only describe the business?**

Yes, a plain description is enough. WeInc's listing gives this example request: "Make a website for Rivera Plumbing in Austin, we do drain cleaning from $120, open Mon-Sat 7am-6pm". According to the listing, a finished draft is in your WeInc account in seconds, with your services, prices and hours on it.

The same approach works for a restaurant, salon, law firm, clinic, gym, church, school, charity, consultant or shop. It also covers online stores, blogs, portfolios, landing pages, and wedding or event pages with RSVPs.